An office coordinator wants colleagues to vote on a lunch spot inside Zoom chat and asks a junior developer to build it. He would like an existing bot to read first. The official Zoom repository list in the Zoom plugin for Claude, kept in Anthropic's knowledge-work-plugins repository, has one for exactly that under Team Chat & Chatbots: `vote-chatbot`, a voting bot for Zoom Team Chat. The same heading offers other small examples. `unsplash-chatbot` sends Unsplash photos in Team Chat, and `catbot` is a cat photo bot. `zoom-team-chat-shortcut-sample` is a recording management shortcut rather than a photo or voting bot. The developer can open github.com/zoom/vote-chatbot for the lunch poll and keep the others as further references.